Page content can leave through a script to whatever address the browser is able to contact. Limiting the browser's outbound connections to the hosts required by the task, through egress rules, narrows where that content can go. Such rules are the precondition for turning on `javascript_exec`, the script-running member of the browser toolset that the Claude Python and TypeScript SDKs offer in beta; until they are in place, keep it disabled.